# Worked example: reading a Compliance API scope error

An admin of a standalone Claude Console organization, meaning one without a parent organization, enabled the Compliance API and then created a Console Admin API key. Activity Feed requests worked. A request to list chats returned HTTP 403 with this body:

```json
{
  "error": {
    "type": "permission_error",
    "message": "Missing required scopes. Got: ['api:admin', 'read:compliance_activities'] Needed one of: ['read:compliance_user_data', 'read:org_audit']"
  }
}
```

**Start with the `Got` list.** It shows the scopes, or permissions, on the key. The presence of `read:compliance_activities` reflects the order in which the admin worked: a Console Admin API key receives that scope only when it is created while the Compliance API is enabled for the organization. That scope gives access to the Activity Feed, the log of who did what and when.

**Move to the `Needed one of` list.** Neither entry is on the key. Creating another Admin API key in Claude Console would not change the outcome, because the content and directory endpoints, chats and files among them, demand scopes that only a Compliance Access Key from claude.ai can hold. Any such endpoint answers a Console Admin API key with a 403 that names the scope its family needs.

**Check whether the right key is obtainable.** Here it is not. A standalone Claude Console organization cannot create a Compliance Access Key, so the content endpoints are closed to it. The admin removed the chat listing step and kept the integration on the Activity Feed.